On Monday morning Hannah, a tech lead, faces three unrelated chores: a bug to fix, a pull request to review and a flaky test to investigate. None of them needs her watching every step, and she has a design document to write.

This is the case Claude Code's agent view is meant for: several independent tasks that Claude can work on unattended. Hannah runs `claude agents` and dispatches the bug fix, the review and the test investigation as three rows, each one a background session that runs without a terminal attached. Then she goes back to her document in another window.

Instead of scrolling through transcripts, she reads each session's state at a glance and checks back when a row needs input or has a result. Agent view is in research preview, so its interface may change.